**Filling in `WorkPollerOptions`**

*Which fields on the Go poller need `param` wrappers? I'm building a webhook-woken worker for a Claude Managed Agents self-hosted sandbox and keep guessing.*

Three of them use `param` helpers: `BlockMs`, `ReclaimOlderThanMs` and `AutoStop`. `Drain` takes a plain `true`. Hand the struct to `environments.NewWorkPoller` along with your context and client:

```go
environments.NewWorkPoller(ctx, client, environments.WorkPollerOptions{
	EnvironmentID:      environmentID,
	EnvironmentKey:     environmentKey,
	BlockMs:            param.Null[int64](),
	ReclaimOlderThanMs: param.NewOpt[int64](2000),
	Drain:              true,
	AutoStop:           param.NewOpt(false),
})
```

The null `BlockMs` makes polling non-blocking, and `Drain` stops the poller once the work queue is empty. `ReclaimOlderThanMs` sets the window for re-claiming items leased to a dead worker. `AutoStop` is off because `HandleItem`, which services each claimed item, force-stops the item itself.